**`Every address for gateway host <host> must be inside its declared network <block>`**

Claude Code's `/login` reports this, along with the offending IP, when the Claude apps gateway's name resolves to an address outside the block declared in the `gatewayInternalNetworks` managed setting. Typical sources are a second site or an IPv6 record on a dual-stack name. With a block declared, every record has to fall inside that single IPv4 block, and private and IPv6 addresses get no exemption. Publish only in-block records for the name on developer machines, or serve a separate internal-only name.